**Server tools ran before Claude refused my request. I resent the original request with the credit token, it went through, and the tools were billed a second time. Is that a bug?**

It's the expected result in `best_effort` mode when the token had to continue the response. With fallback credit (beta), some tokens redeem only if the retry picks up the refused partial output by sending that `content` back. When such a retry doesn't continue the response, the two redemption modes diverge. In `best_effort` mode the Claude API serves the request, which means the server tools run again and are billed again. In `strict` mode the same retry gets a 400 error. To redeem the token, add the refused `content` to the retry.